**Query, filter, query again, or stop and ask the user**

Consider two assistants built on the Claude API. The first researches a topic by running a search, discarding irrelevant hits and searching once more, so iterative querying and result filtering make up most of its job. The second depends on tools where the user must respond at once before the next call can go ahead. Letting Claude drive tools from a script serves the first assistant well and the second poorly. That approach is named programmatic tool calling, and it depends on the code execution tool at version `code_execution_20260120` or later.